Deleting a compaction step is not the answer when the product depends on it, even though client-side compaction invalidates later `thinking` blocks on Claude models with preserved thinking. The approach on the Claude API is to swap it for an append-only form that leaves sent content untouched, or, if no such form exists yet, to measure it and make a decision. A reset that the user invokes to begin a new conversation falls in the same class, which is called a deliberate edit.